Custom delays, draft mode, URL shortening, tags and batch operations are available to Claude Code users who run advanced social media campaigns based on JSON. Users who only need to publish one post have a simpler single-post workflow. Both approaches are supported by Nevo David's Postiz plugin, and its claude.com marketplace listing claims on that basis that Postiz suits automated social media management at scale.